A developer working in Claude Code who wants to look up Codacy issues, add Codacy data to a code review, or get Codacy configured for a project can find all three tasks covered by one marketplace entry. These capabilities arrive as skills for Claude Code, packaged together in the plugin that the Claude marketplace lists under the name Codacy.